**Troubleshooting questions for the view-pdf skill**

These questions concern the view-pdf skill, the interactive PDF viewer in the pdf-viewer plugin of Anthropic's anthropics/knowledge-work-plugins repository.

*Why might changes fail to appear in the viewer that the user has open?*
Each call to `display_pdf` creates a separate viewer. If the tool is called a second time, `interact` calls that carry the new UUID won't reach the viewer in front of the user. The skill therefore tells Claude to call `display_pdf` once per document and to pass the `viewUUID` it returns to every `interact` call.

*Must each action be sent separately?*
No. `interact` accepts the `viewUUID` with one or more commands. The skill tells Claude to group commands in the `commands` array of a single call, where they execute in sequence, and to finish with `get_screenshot` as a visual check.

*Which way do coordinates run?*
The origin is the top-left corner, and Y grows downward. Units are PDF points, each 1/72 inch, so a US Letter page measures 612×792 points. Pages are counted from 1.

*What does every annotation need?*
Three properties are mandatory: `id`, which is a unique string, `type` and `page`.

*Which image sources work for a signature, initials or a logo?*
The `image` annotation's `imageUrl` accepts a local file path or an HTTPS URL, and data: URIs are excluded. Dimensions are detected automatically when they are left out. Users can also drag and drop an image directly onto the viewer. A signature placed as an image is visual only and is not a certified or cryptographic digital signature.